**Q: I've heard the Shopify Sales & CRO Skills - Automations.app plugin for Claude is basically just an email marketing tool. Is that right?**

No, email marketing is only one of the areas it covers. The plugin's listing in the Claude marketplace describes ten skills in total. Together they address Shopify Markets, conversion rate optimization (CRO, the work of turning more visitors into buyers), product pages, and cart and checkout funnels. They also handle coupon profitability, gamified popups and exit-intent popups (the kind shown when a visitor seems about to leave), signup forms, and email marketing. A merchant who wants to check whether a coupon pays for itself or where the checkout funnel loses people is within the plugin's scope as much as one who wants an email drafted.